`rate_limit_error` with status 429 has more than one cause on the Claude API, including hitting a rate limit and reaching the monthly spend cap. On the Messages API, the spend-cap response is marked with an error code inside the `error` object:

```json
"details": { "error_code": "enforced_spend_limit_reached" }
```

Other APIs that return this 429, Claude Managed Agents among them, leave the code out. Only the `message` differs there, and code should not match on it. Retries after a 429 need a limit, because the spend-cap kind fails repeatedly until access resumes.